A developer building a warehouse inventory dashboard wants a red badge on every action that her agent started and the platform then cut short. She has been watching for a dedicated cancellation event, and she never sees one.

In Claude Managed Agents (beta, header `managed-agents-2026-04-01`), a session with async tools has the agent make tool calls from scripts. When the server closes such a call, it writes a result event with `is_error` set to `true`. Java and PHP spell the field `isError`, and C# and Go spell it `IsError`.

Which event carries the result depends on the kind of call:

| Kind of call | Event written |
| --- | --- |
| One of the agent's custom tools | `user.custom_tool_result` |
| An MCP tool | `agent.mcp_tool_result` |
| A built-in tool | `agent.tool_result` |

Her dashboard should watch all three types and check the error flag on each.